**Q: For US marks, doesn't the 6-month grace period also cover a gap in actually using the mark? Asking because of how the ip-legal portfolio skill flags things.**

No. According to the portfolio skill in the ip-legal plugin of claude-for-legal, the 6-month grace period, which carries a surcharge, applies to the §8 and §9 filings, and there is no grace for the underlying use itself.

The skill's US trademark timeline starts with a §8 Declaration of Use between the 5th and 6th anniversary of registration, or a §71 filing for Madrid designations. A combined §8/§9 renewal follows at 10 years and every 10 years after that. §15 Incontestability becomes available after 5 years of continuous use. The skill treats these dates as reference only, to be confirmed against USPTO TSDR before acting.